**Working curl example for listing compliance groups?**

*Need something to paste into a terminal, including how the key gets sent.*

Anthropic's example request for the Claude API's List Compliance Groups endpoint is this:

```bash
curl https://api.anthropic.com/v1/compliance/groups \
    -H 'anthropic-version: 2026-10-21' \
    -H "Authorization: Bearer $ANTHROPIC_COMPLIANCE_API_KEY"
```

It authenticates with a compliance API key, read from the `ANTHROPIC_COMPLIANCE_API_KEY` environment variable and sent as a Bearer token in the `Authorization` header. The other header, `anthropic-version`, is set to `2026-10-21`. The endpoint uses the `GET` method on `/v1/compliance/groups`, and the example passes no query parameters, since `limit`, `name_prefix` and `page` are all optional. A 200 response returns the groups in a `data` array.